In the employment-legal plugin of claude-for-legal, the `cold-start-interview` setup skill asks for a mix of recent employment documents: termination memos, offer letters, severance agreements, PIPs (performance improvement plans) and accommodation requests. It calls ten a good floor and says twenty gives a much clearer picture. If the user has an HRIS (HR information system) or good document visibility, Claude aims for 10-20. If visibility is poor, Claude accepts whatever can be pulled and flags each practice-profile section built from fewer than 10 documents with `[LIMITED DATA — N documents reviewed]`.